SWE-bench Pro scores in Anthropic's cost measurements for Claude models come from a 482-problem subset chosen to fit Anthropic's evaluation harness. They are not comparable to the public SWE-bench Pro leaderboard. They are also not comparable to the SWE-bench Pro results in the Claude Opus 5.5 system card, because the system card's runs used `max` effort and a different problem set.